**`/fast` and fast mode in Claude Code Remote sessions**

`/fast` is a command that could be typed inside a Claude Code Remote session to apply fast mode, starting with Claude Code 2.1.271, released September 14, 2026. That release brought fast mode to Remote sessions on cloud runners and on self-hosted runners alike. The host's own fast-mode setting also applied to the session, so typing `/fast` was one of two routes. Both routes took effect only where the user's organization allowed fast mode.